Some conversations in the new unified Claude experience on Enterprise plans are removed together as a group, without anyone deleting them one by one. This happens to conversations that belong to a project, which are deleted along with it. The trigger is either the user deleting that project or inactivity, meaning that the project and every conversation in it have been inactive for the project's retention period.